Automatic caching launched on two platforms on February 19, 2026: the Claude API and Microsoft Foundry. The feature belongs to the Messages API and caches the last cacheable block when the request body carries a single `cache_control` field. It did not replace block-level cache control. The two worked alongside each other, which left room for fine-grained optimization.